**Q: Minimum predefined role to look up available models on Claude Models on Google Cloud (Anthropic managed)?**

`roles/claude.viewer` (Claude Viewer) is sufficient. Two IAM permissions cover the model routes. `models.list` authorizes `GET /v1/models`, the listing route, and `models.get` authorizes `GET /v1/models/{model_id}`, the route for a single model identified by its ID.

Both are read-only permissions, and every predefined role holds both: Admin (`roles/claude.admin`), User (`roles/claude.user`) and Viewer. A script that only lists models or fetches one by ID can run as a Viewer. If the script goes on to send a message with `POST /v1/messages`, it needs `messages.create`, which Viewer lacks and which User and Admin hold.